**Telling the two calendar loops apart by their requests**

Two Python programs in Anthropic's tool-using agent tutorial both loop on `stop_reason == "tool_use"` with `claude-opus-5-6`. One sends no `tool_choice` at all, offers both `create_calendar_event` and `list_calendar_events`, and processes every tool request (`tool_use` block) a response contains; that is Ring 3, the parallel-calls version. The other offers only `create_calendar_event`, reads a single request from each response, and includes `tool_choice={"type": "auto", "disable_parallel_tool_use": True}` in every call; that is Ring 2, where the agentic loop is introduced.